Which outside connectors do staff lean on most in Excel? Gabriel, a workplace tools manager, groups his traces by tool name and finds no connector names at all.

Claude for M365 normalizes names on the spans it sends to a custom OpenTelemetry collector, an option for Claude Enterprise organizations and direct-provider deployments on Amazon Bedrock, Google Cloud Vertex AI, Microsoft Foundry, or an LLM gateway. On an `agent.tool_execution` span, `tool_name` shows built-in identifiers such as `get_cell_ranges` or `execute_office_js`. MCP connector tools appear as `mcp_tool`, and any other name that is not the add-in's own appears as `unknown_tool`.

Gabriel can still split usage broadly. `tool.owner` is `first_party` for built-in tools or `third_party` for MCP connector tools. `tool.caller` is `direct` when the add-in runs the tool or `server_tool` when the model provider does. `tool.id` is the unique invocation ID.